Picture a Python job that finds `programs.efs` equal to `None` on a user profile (`nil` in Ruby, `None` in Rust, `Optional.empty()` in Java, `null` elsewhere). That result is either expected or a reason to follow the procedure "A customer has no status." An `inactive` feature the platform relies on may likewise mean asking the Anthropic account team, unless the customer gets zero data retention (ZDR) instead of Enterprise Frontier Safeguards (EFS), where the rules for stopping ZDR apply. Both follow-ups are for the case where the platform didn't remove the customer's EFS eligibility mark.